On his first morning at a logistics firm, a new dispatcher hears that Claude is available in the team's Slack channels. He has a question about a delivery schedule, but he doesn't know what name to type to get Claude's attention.

The name is `@Claude`. His company uses Claude Tag, the Slack integration offered on Team and Enterprise plans, and Claude Tag runs in the team's channels under that handle. In the thread about the schedule, he tags it and states the job:

```
@Claude please turn the notes in this thread into a list of open questions about Friday's deliveries.
```

The handle is the same for him as for his colleagues, because `@Claude` is the organization's shared identity in Slack. Any person in the channel can tag it into a thread, including someone who has just arrived.